With five minutes on the leadership agenda, a team lead at a publishing company must explain why her group should keep its agentic coding tools. She has charts of several metrics and fears that they will blur together for the audience.

Anthropic's guide "How to scale agentic coding across your engineering organization" suggests a plainer route. It says the most persuasive measure is sometimes the simplest: concrete examples of tasks that now take a fraction of their previous time. According to the guide, when a team can point to specific, meaningful efficiency gains, "the value becomes self-evident."

To follow this, she would pick real tasks from her team's work and state how long each took before and how long it takes now. The guide says "sometimes", and it presents such examples alongside broader indicators like sprint throughput and developer satisfaction.